# Code review: claim checks in a Python gateway for Claude Tag

A gateway registered in Federated agent access as `https://gateway.example.com` receives Claude Tag identity tokens (JWTs). In this submission, `claims` is the payload after a JWT library has verified signature, issuer and expiry.

```python
def allowed(claims):
    if claims["aud"] != "https://gateway.example.com":
        return False
    if set(claims) - KNOWN_CLAIMS:
        return False
    if "admin" in claims.get("roles", []):
        return True
    channel = claims.get("slack_channel_id")
    return channel is None or channel in ALLOWED_CHANNELS
```

**The audience comparison.** `aud` is a JSON array holding one element, though some libraries print it as a bare string. Pass the address to the library's audience option. The expected value is the HTTPS address you registered, a bare host on the standard port that the console stores in lowercase. The audience names the destination and says nothing about the organization, and this function never checks `sub`.

**Rejecting unknown claims.** Tokens may hold claims that Anthropic uses internally for audit, and more may be added. Ignore them, and never authorize on them.

**The `roles` branch.** It can never match, because the token has no `roles`, `groups` or `scope` claim and nothing that names the person making the request. Substituting `platform_user_id`, `actor_sub` or `account_id` fails too, since those names are reserved and missing from every token.

**The missing channel.** `slack_workspace_id` is sent for requests from a Slack workspace your organization owns, except in cases such as a channel shared with another Enterprise Grid workspace. `slack_channel_id` accompanies it only when Claude is acting in one channel. Absent claims are omitted, never empty, and a rule that needs the channel should refuse a token without it.

```python
def allowed(claims):  # library already checked aud
    if claims["sub"] not in ALLOWED_SUBJECTS:
        return False
    return claims.get("slack_channel_id") in ALLOWED_CHANNELS
```